Among thousands of drone photos of solar panels, a few crash an inspection service's retry logic. The service marks each image block with `"transformations": {"oversized_image": "error"}`, so the Claude API rejects anything it would resize. The handler then looks for a target such as `1456x819` in the error text, and for these photos it finds none.

They hit a second kind of rejection. When the dimensions of a marked image cannot be determined, the Messages API rejects the image instead of passing it through. The message reports that the source dimensions could not be determined, and it is not the resize message. This keeps the guarantee whole: no image that sets `"error"` reaches the model resized. Give the handler a separate branch for this message that sets the photo aside for inspection.